**Preparing a session before defining an outcome**

A session for a writer agent needs an environment and an agent to point at: the environment's ID, plus the agent's ID and version. The Claude Cookbook Outcomes guide of May 3, 2026 obtained these in Python by creating an `anthropic_cloud` environment with unrestricted networking, then the agent, then the session. These are the `environments`, `agents` and `sessions` `create` methods of the Claude Managed Agents beta, under `client.beta`.

```python
BETAS = ["managed-agents-2026-04-01"]

env = client.beta.environments.create(
    name="research-brief",
    config={"type": "anthropic_cloud", "networking": {"type": "unrestricted"}},
)
writer = client.beta.agents.create(
    name=..., model="claude-sonnet-5-5", system=..., tools=[...], betas=BETAS
)
session = client.beta.sessions.create(
    agent={"type": "agent", "id": writer.id, "version": writer.version},
    environment_id=env.id,
    title=...,
    betas=BETAS,
)
```